# Questions and answers: why the Managed Agents idle webhook says so little

These answers follow the setup guide of the Linear quickstart in `anthropics/claude-quickstarts`, where a bridge server posts a Claude Managed Agent's reply into a Linear issue.

**What is a webhook?**
The guide glosses it as "call me when something happens". You register a URL with a service once. Each time the event fires, the service sends that URL an HTTP POST with a small JSON body describing it. The receiver does not poll and keeps no connection open.

**What does Anthropic send when a session goes idle?**
The `session.status_idled` payload has only this shape, by design:

```
{type, id}
```

**Where does the agent's answer come from, then?**
From two follow-up calls that the handler always makes. `sessions.retrieve(id)` returns the session's metadata, and `sessions.events.list(id)` returns the output.

**Why not include the output in the payload?**
The guide describes the webhook as "a doorbell, not a delivery". When the signal is pushed and the data is pulled, retries stay cheap and the data is never stale.

**How does a bare session ID tell the bridge where to reply in Linear?**
At session creation the bridge sets `metadata: {linear_session_id, linear_org_id}`. On the idle event it retrieves the session and reads those keys back, and they identify the destination.

**Does the bridge need a database for that?**
No. The session's `metadata` is the entire routing state, so the bridge needs no database or mapping table. This is the sense in which it is stateless.